**We store one `author_model` value per message. Any reason that schema falls short?**

It can, for streamed requests that use server-side fallback. That Claude API beta (header `server-side-fallback-2026-07-01`) retries a refused request on another model inside the same call, and the second model may take over after text has already arrived. A single response can therefore hold text written by more than one model.

If your app labels or logs who wrote a response, watch for the `fallback` content block, which marks the point where another model takes over. Its `from.model` names the model handing off and its `to.model` names the model continuing. One column can still hold the last tracked model; recording the handover point as well shows which model produced which part.